Two Claude models are shortlisted for an agent that fixes broken data pipelines overnight. The engineer choosing between them sorts the price list and is about to pick the lower row.

Sticker price does not settle this choice. On the Claude API, a model with a higher per-token price can be the cheaper option if it finishes the job in fewer turns. A cheaper model that fails still bills its tokens, then bills the retry, and then the team pays whatever the failure costs downstream, which in this case is a stale report at eight in the morning.

The comparison that answers the question is cost per completed task: run both candidates against the project's eval and read cost and quality together. Model choice is a tradeoff lever, so it comes after free wins such as prompt caching.